**The `organization_id` query parameter on Plugins API and Connectors API reads**

`organization_id` selects which linked organization a Plugins API read returns when the call uses a Compliance Access Key. Every call reads exactly one organization. If the key covers the Claude Enterprise parent organization and the parameter is absent, the call reads the linked organization where the key was created. The value can be a linked organization's UUID or its `org_`-prefixed ID. Read endpoints of the beta Connectors API treat the parameter identically:

```bash
curl --fail-with-body -sS \
  "https://api.anthropic.com/v1/organizations/connectors?organization_id=91012d09-e48b-438e-a489-1bebfd8fa6f9" \
  -H "x-api-key: $ANTHROPIC_COMPLIANCE_ACCESS_KEY" \
  -H "anthropic-version: 2026-10-21" \
  -H "anthropic-beta: ce-connectors-2026-09-16"
```